**Q: A callback arrived at our Linked billing redirect URI with a code and a valid `state`, but no `iss` at all. Go ahead with the exchange?**

No, stop there. After a customer approves your app in Linked billing (beta, part of Claude Platform OAuth), the callback has to pass two security checks, and a missing value fails just as a mismatched one does:

- `state` must match the value your back end stored, which shows that the same browser came back.
- `iss` must be `https://identity.anthropic.com/users`, which shows that the callback came from Claude.

Only when both pass do you move on. The next check is whether the callback carries an `error` parameter instead of a code. If it does, no connection was made and there is nothing to exchange.